The Craft plugin for Claude, listed on the Claude Marketplace under the tagline "Notes & second brain", includes six tools whose names begin with `blocks_`, along with one tool named for Markdown. The block tools cover the actions get, add, update, delete, move and revert. Their exact names, with the Markdown tool last, are:

```
blocks_get
blocks_add
blocks_update
blocks_delete
blocks_move
blocks_revert
markdown_add
```